"Name the sections" and "ask for both deliverables at once" are two techniques behind the campaign-brief prompt for Claude Cowork. Listing objective, audience, message, channels, timeline, and metrics up front makes Claude follow the team's template, so reviewers don't have to remap a generic outline. Including "build a short deck from the brief" in the same prompt produces the kickoff slides in the same pass, so brief and deck tell exactly the same story.